The communications director of a bicycle manufacturer must tell her board how visible the company is in AI answers. Before adopting anything, she wants to see exactly which tools are on offer for that job.

The Ahrefs plugin's listing in the Claude marketplace says it monitors brand visibility across traditional search and AI platforms, and it lists nine Brand Radar tools, all prefixed `brand-radar-`. Three stand alone:

- `brand-radar-ai-responses`
- `brand-radar-cited-domains`
- `brand-radar-cited-pages`

The other six come as history and overview pairs for impressions, mentions and share of voice, abbreviated `sov`:

- `brand-radar-impressions-history` and `brand-radar-impressions-overview`
- `brand-radar-mentions-history` and `brand-radar-mentions-overview`
- `brand-radar-sov-history` and `brand-radar-sov-overview`

The share of voice pair lines up with a use that the listing states directly, which is measuring share of voice in LLM (large language model) responses.